**Q: Suppose I misremember a statute number or a deadline while setting up the regulatory-legal plugin. Does the interview just record whatever I say?**

It isn't supposed to. The cold-start-interview skill in Anthropic's regulatory-legal plugin (claude-for-legal repository) tells Claude to check legal facts you state before writing them into the configuration, provided the fact is something Claude can sanity-check. This covers rule citations, statute numbers, case names, deadlines, thresholds, jurisdictions and registration numbers.

If your answer conflicts with Claude's understanding or with something you pasted, Claude is to raise it and let you decide: "You said the threshold is X; my understanding is Y — can you confirm which goes in the profile? `[premise flagged — verify]`"